**Which kinds of tools can Anthropic's HR plugin connect to?**

Seven kinds. The HR plugin (`human-resources`) in Anthropic's knowledge-work-plugins repository defines seven connector categories, and each has a placeholder that the plugin's files use to mean whatever tool the user connects in that category:

- ATS: `~~ATS`
- Calendar: `~~calendar`
- Chat: `~~chat`
- Email: `~~email`
- HRIS: `~~HRIS`
- Knowledge base: `~~knowledge base`
- Compensation data: `~~compensation data`

The last two placeholders contain a space, and `~~ATS` and `~~HRIS` are written in capitals, while the other five are lowercase.